Lena maintains an agent library. Her first webhook registration succeeds, but the renewals are rejected, because she adds the argument headers only on the first call. The MCP Events extension (SEP-3415, created 2026-10-05, status Final) requires them every time.

A server can mark properties of an event type's `inputSchema` with `x-mcp-header`, and clients on Streamable HTTP MUST support that annotation. For each annotated property that has a value in `params.arguments`, the client MUST set an `Mcp-Param-{Name}` header, encoded as the transport describes. This applies to `events/poll`, `events/stream`, `events/subscribe` including each refresh, and `events/unsubscribe`.

Two parts of Lena's library are exempt. Clients on other transports MAY ignore the annotation. Her webhook receiver should not look for these headers either: webhook deliveries are not MCP requests and carry no `Mcp-Param-*` headers.